At a property management firm, Claude's calls to the maintenance-ticket tools start failing now and then. The same week, a developer discovers that the credential which authenticates the outbound connection to Anthropic was pasted into a public chat. Did someone read the tickets?

The firm uses an MCP tunnel in Claude Enterprise, and the exposed credential is the connect token, which authenticates the tunnel client's outbound TLS connection. Holding only this token doesn't let anyone read the tunnel's requests, because the TLS session encrypts them from Anthropic to the firm's proxy. It does let the holder divert requests to a tunnel client of their own, and those requests can fail, which is consistent with the symptom.

The developer should follow the leak response for a single kind of token. If the setup token or a private key could also be exposed, reading becomes possible and the compromise response applies.